# Claude Code's write block on the AWS files

Claude Code's write block covers some writes to the AWS files on the host of a Claude Desktop SSH remote session on Amazon Bedrock. Claude's file-editing tools are blocked for everything under the files' folder, but not for the folders above it. Where Claude Code's sandbox runs, sandboxed shell commands can't write to `config` and `credentials`; don't rely on that in a session that can write to their folder, such as one opened in the home directory. The block is Claude Code's own check, not a file permission. Claude can read the files, and other programs running as the user can change them.